In an MCP tunnel deployment on Claude Platform (research preview), `upstream.allowed_ips` serves as the proxy's primary defense against SSRF, or server-side request forgery. Its contents are CIDR ranges, and the hardening recommendation is to keep them as small as possible while still covering the upstream MCP servers, which are the servers behind the tunnel. A range wider than those servers require goes against that recommendation.